Structured outputs support Fable and Mythos in matching versions. This stable Claude Platform feature makes a response follow a JSON schema sent with the request, and the supported IDs pair up as follows:

- Version 5: `claude-fable-5` and `claude-mythos-5`
- Version 5-1: `claude-fable-5-1` and `claude-mythos-5-1`
- Version 5-2: `claude-fable-5-2` and `claude-mythos-5-2`

One further Mythos ID, `claude-mythos-preview`, is supported too.